**A 400 error when listing compliance review cases**

If a call to `GET /v1/compliance/review/cases`, the beta List Review Cases endpoint of the Claude API, fails with status 400, compare its headers with its query string. One documented cause is a missing `user_profile_id` parameter on a request that includes the `anthropic-user-profile-id` header. The following combination is rejected, because the header is present and the query is empty:

```
GET /v1/compliance/review/cases
anthropic-user-profile-id: <profile id>
```